Reviewing a month of results, a continuous improvement engineer spots two oddities: an availability figure above 1 on one day, and an empty overall score on another. He suspects a bug.

Both are allowed by the pulse day record contract in the claude-for-manufacturing plugin. The record stores `oee`, the site-level overall equipment effectiveness for the day, as a number from 0 to 1 or null. Its components sit beside it: `availability` and `performance`, each a number or null, and `quality`, 0–1 or null.

`availability` may exceed 1 on unscheduled overtime, and it is never clamped, so the high figure can be genuine. The empty score follows another rule: null is not 0, and a missing component is never 1.0. A component that could not be computed is null, and so is `oee`. He should read that day's score as not computed.